**`idleCompaction` in Claude Code**

`idleCompaction` controls whether Claude Code can compact a long conversation that has been left idle. Compaction replaces the message history with a summary. The idle form can happen while the conversation is on the one-hour TTL, which is a prompt cache lifetime of one hour. Setting `idleCompaction` to `false` turns idle compaction off, and doing so requires Claude Code v2.1.290 or later.